**Q: What exact text gets Claude Fable 5.1 to edit in place, and where in the request does it belong?**

Append this instruction to either the system prompt or the first user message:

```text
The number of tokens used to edit files is best minimized, all else being equal. Therefore, when it will not affect the end result, try to surgically edit a file rather than rewrite the entire thing.
```

Without it, Claude Fable 5.1 rewrites whole text files more often than Claude Fable 5 does, which costs extra output tokens and time unless the file is short or mostly changing. With it, Claude Fable 5.1 behaves like Claude Fable 5 on small and medium changes. The wording asks for surgical edits only when the end result is unaffected.